Working from a field station with a sluggish link, geologist Ingrid asks Claude Code to tidy a plotting script. After a long wait it gives up, and she wants to know what ran out.

The message she got was:

```text
Request timed out
```

In Claude Code, this means the API didn't respond before the connection deadline. The default request timeout is 10 minutes, controlled by the `API_TIMEOUT_MS` environment variable, whose default is `600000` milliseconds. It is the time each attempt has to receive its response headers and doesn't limit how long a streaming response runs afterward. A non-streaming attempt in a local session gets 300 seconds unless the variable has a positive value.

Ingrid can retry the request. If the message goes on to name an environment variable, she should do what it says; frequent timeouts on a healthy network call for connection troubleshooting.